During code review on a language-school booking system, a junior Java developer flags a builder with nothing between `builder()` and `build()`, assuming a colleague forgot to fill in its values.

The line is complete. In Claude Managed Agents (beta), async tools are turned on for a session by passing an instance of `BetaManagedAgentsSessionAsyncToolsEnabledParams` to `.asyncTools(...)` on `SessionCreateParams.builder()`. The Java SDK class is built without arguments, and it is imported from `com.anthropic.models.beta.sessions`:

```java
import com.anthropic.models.beta.sessions.BetaManagedAgentsSessionAsyncToolsEnabledParams;
import com.anthropic.models.beta.sessions.SessionCreateParams;

var session = client.beta().sessions().create(SessionCreateParams.builder()
    .agent(agent.id())
    .environmentId(environment.id())
    .asyncTools(BetaManagedAgentsSessionAsyncToolsEnabledParams.builder().build())
    .build());
```

The option is given at session creation, next to the environment ID, and the agent it refers to must already exist.